Finding out the status of a vendor agreement is one of the tasks covered by the Legal plugin for Claude, which is made for in-house legal teams. Reviewing a contract's clauses against the negotiation playbook is handled by a different command, `/review-contract`. For the status check itself, the command to use is `/vendor-check`.